A consultant named Beatrix runs administration scripts for several client companies that use Claude. She keeps a text file noting which setup belongs to which company, and she would like each script to print whose account it is talking to before it changes anything.

The Anthropic TypeScript SDK offers `client.organization.retrieve()` for organization details. It calls GET /v1/organizations/me and returns an `OrganizationInfo`. Unlike `client.models.retrieve` or `client.skills.retrieve`, it takes no arguments at all: there is no ID to pass and no parameters object, and the path ends in the fixed word `me`.

```ts
client.organization.retrieve()
// GET /v1/organizations/me -> OrganizationInfo
```

Beatrix should watch the singular and plural forms when she reads logs: the SDK property is `organization`, and the URL uses `organizations`.